At Oyelaran's company, model traffic passes through a central gateway that handles cloud sign-in. As the platform administrator, he has been issuing developers cloud credentials they shouldn't need, only so that Claude Code can authenticate from each laptop.

Claude Code has environment variables that skip this step, and the right one depends on the platform behind the gateway:

- `CLAUDE_CODE_SKIP_ANTHROPIC_AWS_AUTH` skips client-side authentication for Claude Platform on AWS, for gateways that sign requests themselves.
- `CLAUDE_CODE_SKIP_ANTHROPIC_GOOGLE_CLOUD_AUTH` skips Google Cloud authentication for Claude Models on Google Cloud (Anthropic managed), for gateways that attach the credentials themselves.
- `CLAUDE_CODE_SKIP_BEDROCK_AUTH` skips AWS authentication for Amazon Bedrock, for example when using an LLM gateway.

His gateway fronts Amazon Bedrock, so the third one applies. Placed under the `env` key of a `settings.json` file, it applies every time `claude` runs.